**MCP connector in a Claude plugin**

An MCP connector is the piece of a Claude plugin that lets Claude read from or act in a developer's product or data. It points at a remote MCP server, which the developer is responsible for building and hosting. When the server's tools act on the user's own account, the connector uses OAuth sign-in. Developers include a connector whenever Claude has to reach into their product in this way.